A solo practitioner has taken a case in a small court where he has never appeared, and his monitoring tool shows a confident due date for it. If the tool is the `docket-watcher` managed agent from Anthropic's anthropics/claude-for-legal repository, that confidence is a warning sign. The agent's deadline mapper applies a jurisdiction-rule table configured by the deploying team. When the table does not cover a court, the mapper must never fall back to a silent default and must instead produce these two values:

```yaml
confidence: low
needs_verification: true
```

The README puts it as "An unknown court is not a default." It says that a confident deadline on an obscure court means the rule table should be treated as stale until proven otherwise. The practitioner should distrust the table's handling of that court and verify the date against the court's actual rules.